An engineer at a furniture retailer deploys the Claude Enterprise MCP tunnel for an inventory service with `kubectl apply`. While troubleshooting, he asks an Owner for a fresh setup token and tries to get the setup component to run again. It never starts, and he suspects a broken deployment.

The cause is the install's certificate option. Setup doesn't run when that option is your own server certificate, and `kubectl apply` deployments require exactly that option. A new setup token therefore won't trigger setup on his install.

The same holds for any install configured with its own server certificate, whichever deployment tool it uses. For research preview tunnels, these repair instructions apply only on release 3.0.0 or later.